Rush orders at a sign-printing shop get keyed into an aging desktop layout program by an agent that operates the screen. The developer switched the agent from Claude Haiku 4.5 to Claude Haiku 5.5, and now every run ends in an error before the first click.

The cause is the version of computer use named in the request. Claude Haiku 5.5 returns an error for `computer_20250124`, a breaking change from Claude Haiku 4.5.

| Identifier | On Claude Haiku 5.5 |
| --- | --- |
| `computer_20250124` | Returns an error |
| `computer_toolset_20260801` | The replacement |
| `computer_20251124` | Also works on Amazon Bedrock |

The fix is to replace `computer_20250124` with `computer_toolset_20260801`. If the shop runs its agent through Amazon Bedrock, it has a second choice and can use `computer_20251124` there.